Tool sets differ across the code-review team pattern in Claude Managed Agents (beta): the reviewer is read-only, the test writer edits and runs code, and the engineering lead has `web_fetch` and `web_search` switched off through `configs`. One setting is common to all three. Every agent has its own `agent_toolset_20260401` entry, and each entry repeats `"permission_policy": {"type": "auto"}` in its `default_config`. The three values, as written for the Python SDK:

```python
# reviewer
"default_config": {"enabled": False, "permission_policy": {"type": "auto"}}
# test writer
"default_config": {"enabled": True, "permission_policy": {"type": "auto"}}
# lead
"default_config": {"permission_policy": {"type": "auto"}}
```